A regulator's speech and its final rule do not get the same weight in a regulatory feed check. Speeches, blogs and statements are filed as FYI or dropped according to the user's threshold, guidance counts as review-worthy, proposed rules (NPRMs) are usually review-worthy with their comment deadlines logged every time, and final rules are usually "always material". This ranking is the Classify step, Step 2, of reg-feed-watcher, a skill in the regulatory-legal plugin of Anthropic's claude-for-legal repository. The threshold it applies lives in `~/.claude/plugins/config/claude-for-legal/regulatory-legal/CLAUDE.md`.